**Which itinovo CRM skill fits the job? A decision guide**

The itinovo CRM plugin for Claude works on itinovo, a CRM used in the travel trade. Its marketplace listing shows skills including confirm-with-suppliers, follow-up-open-quotes, import-clients, load-supplier-price-list, log-client-emails and offer-to-template. Four situations below can each be matched to one of them, following the listing's descriptions.

**A quote has not been settled.** Choose follow-up-open-quotes. It looks through itinovo for quotes still awaiting an answer, which covers those sent without a reply, those opened, those carrying a change request, those that have expired, and drafts that were never sent. For each one it proposes what to do next, for example a follow-up task.

**A trip is sold but its suppliers have not confirmed.** Use confirm-with-suppliers. It requests confirmation of the trip's services, pursues suppliers who have not yet replied, and writes down what each confirmed, namely code, price, option, cancellation terms and payment dates.

**Client records are held somewhere else.** Turn to import-clients, which accepts a spreadsheet, a CSV or an export from a different CRM. Names, countries and phone numbers get cleaned, and a client who already exists in itinovo is updated rather than entered twice.

**A booking's correspondence sits in a mailbox.** The right skill is log-client-emails. It finds the messages exchanged with that booking's client in Outlook, Gmail or another mailbox, using that mailbox's own connector, and records them in the booking so that its Communications tab contains the full history.